The `description` field in the frontmatter of a skill's SKILL.md must be written in the third person, under the writing style requirements of the skill-development skill in Anthropic's plugin-dev plugin for Claude Code. It gives one correct pattern and two incorrect ones.

Correct:
```yaml
description: This skill should be used when the user asks to "create X", "configure Y"...
```

Incorrect:
```yaml
description: Use this skill when you want to create X...
description: Load this skill when user asks...
```